On his second week, a paralegal is asked which yearly state reports the company's subsidiaries still owe. He has the corporate-legal plugin from Anthropic's anthropics/claude-for-legal repository, but he has not learned its commands and wonders whether ordinary wording will reach the right tool.

The plugin's entity-compliance skill, which tracks filing deadlines by entity and jurisdiction, lists the phrases it is meant to answer. Its description says to use it when a user says "entity compliance", "filing deadlines", "annual reports due", "entity tracker", "what filings are due", "entity health", or "good standing". His question matches two of these directly, "annual reports due" and "what filings are due". The skill keeps its data in `compliance-tracker.yaml` and surfaces what falls due in the next 30/60/90 days.